Tomás runs people operations alone at a growing startup. After installing an HR assistant, he asks a colleague which kinds of tool come set up in advance and which ones arrive with nothing.

For the HR plugin in Anthropic's knowledge-work-plugins repository, three connector categories have no pre-configured MCP (Model Context Protocol) server: ATS (applicant tracking system), HRIS (human resources information system) and compensation data. For these, the plugin lists only other options, such as Greenhouse for `~~ATS`, Workday for `~~HRIS` and Pave for `~~compensation data`. Those `~~` names are placeholders for whatever tool the user connects.

The other four categories, which are calendar, chat, email and knowledge base, do have included servers. To cover the three gaps, Tomás connects an MCP server of his own choosing in each category. The plugin's commands also work standalone when he provides the context and details himself.